**A Messages API rating does not carry over to agents**

Citations and effort are both rated "Yes" for zero data retention and for HIPAA in the platform features eligibility table, but those ratings describe use through the Messages API. The table covers features that relate to two products, some available in only one of them, and the second product follows a different rule. In Claude Managed Agents, features are not eligible for HIPAA readiness, nor for legacy zero data retention (Legacy ZDR) unless the Managed Agents are self-hosted.